**Making IAM grants resolve for federated users**

For IAM grants on Google Cloud's Agent Platform (formerly Vertex AI) to resolve for Claude Desktop on 3P users who log in through a third-party identity provider (IdP) during in-app Google sign-in, those users have to exist in Cloud Identity. Provision them with Google Cloud Directory Sync or with SCIM from your IdP. The login itself is handed to the IdP by an SSO profile, which you create in the Google Admin console and assign to the users' organizational unit. Together these steps configure Cloud Identity as a broker.